Re-rendering the top-level `system` prompt or growing the `tools` list between requests costs earlier reasoning on Claude API models with preserved thinking, Claude Opus 5.5 among them. For changes that arise after a conversation has started, the platform offers `role: "system"` messages, `clear_at`, `tool_addition` and `tool_removal`. A tool can also be defined within a message, but only with the beta `inline-tools-2026-09-15`. All of this falls under the feature called mid-conversation system messages and tool changes.